**Cost, naming and lifespan: three checks when adopting a Claude model**

Choosing a model such as Claude Opus 5.5 raises three general questions, and each has its own Claude Platform page beneath platform.claude.com/docs/en/about-claude/. What will it cost? The full price list is on Pricing. How do its ID, aliases and pinned snapshots work? That is the topic of "Model IDs and versioning". What is its lifecycle status, and what retirement commitment applies? Those answers are on "Model deprecations".